**Helm keeps my values in its release history. For the MCP tunnel chart that includes the federation rule ID and organization ID. Did I just leak credentials?**

You didn't. In Anthropic's Helm chart for MCP tunnels (research preview on Claude Platform, chart 2.1.0), the `api.wif.*` values, such as `federationRuleId` and `organizationId` for Workload Identity Federation, are identifiers. They aren't secrets, so having them in Helm's release-history Secrets poses no risk.

The sensitive data at rest is elsewhere: the `mcp-tunnel` Secret that the chart's setup component creates during a programmatic install. It contains the tunnel token and TLS private keys. Apply your organization's standard practices for protecting Kubernetes Secrets to the namespace that holds it.